Asking one question and having it checked against all of a company's connected tools at once is the job of a skill in Anthropic's knowledge-work-plugins repository on GitHub. Claude is told to break the question apart, search the connected MCP sources (chat, email, cloud storage and other linked tools) in parallel, and combine what comes back. That skill is `search`, part of the enterprise-search plugin. It lives at enterprise-search/skills/search/SKILL.md under anthropics/knowledge-work-plugins, and its argument hint is "<query>".